Sofia, a QA engineer, is testing an analytics panel that appears in chat after a user types "show me analytics". Changing a filter shows stale numbers, and she needs the expected order of messages to find the broken step.

The panel is an MCP App, an interactive interface from a Model Context Protocol (MCP) server running in an iframe. A typical flow goes like this:

1. The agent sends `tools/call` to the MCP server and gets the result.
2. The agent pushes that tool result to the app iframe.
3. The user interacts, and the app sends a `tools/call` request to the agent.
4. The agent forwards it to the server, which returns fresh data.
5. The agent passes the fresh data to the app, which updates.
6. The app can send a context update to the agent.

Sofia's stale filter points to steps 3 through 5.